**Pointing `ant` at Claude Models on Google Cloud (Anthropic managed)**

A developer using Claude Models on Google Cloud (Anthropic managed) from the `ant` CLI leaves out the general `--workspace-id` and `--base-url` flags. That platform has a dedicated set. The workspace goes in `--google-cloud-workspace-id` and the base URL in `--google-cloud-base-url`, while the project and the location are set with `--google-cloud-project` and `--google-cloud-location`. Together, these four make up the `--google-cloud-*` family of global flags.